To guard against records being replaced, an engineer at a hotel-concierge chatbot company has sketched a nightly job that compares file hashes in a customer's bucket. Before building it, he reads what Anthropic's writer role is permitted to do.

With a customer-held bucket under Enterprise Frontier Safeguards (EFS) on Claude Platform, the Amazon S3 Terraform setup file allows `s3:PutObject` under `transcripts/*` on these conditions:

```hcl
Condition = {
  StringEquals = {
    "aws:SourceIdentity"                             = "anthropic-efs-transcripts"
    "s3:x-amz-server-side-encryption"                = "aws:kms"
    "s3:x-amz-server-side-encryption-aws-kms-key-id" = aws_kms_key.retention.arn
  }
  Null = { "s3:if-none-match" = "false" }
}
```

A transcript write therefore comes from source identity `anthropic-efs-transcripts`, requests SSE-KMS, identifies the bucket's key by full ARN and sends `If-None-Match`. S3 refuses it when the name is already in use. The excerpt is from the review-only copy; customers run only the file offered in the **Connect storage** dialog box.